**Monitoring the health of an issuer's JWKS endpoint**

Anthropic fetches a federation issuer's signing keys automatically, at periodic intervals and in the background. This activity is known as JWKS polling. Someone who wants to check whether the issuer's JWKS endpoint is healthy can look at a summary of the most recent fetches. In the Claude API, that summary is carried by the fields of the `FederationIssuerPollStatus` object, which describes the polling status for a federation issuer.